**A fix was uploaded after a rollback, but members still get the old version**

After rolling a plugin back to an earlier version through the Plugins API, you may store a corrected version and find that members remain on the old one. This is expected. The rollback pinned the plugin permanently, meaning the fix is served only once someone explicitly selects it. The pin came from setting `served_version_id` to the earlier version, and that same field is how you choose the corrected version after its content scan reads `pass` or `warn`.